How can an AI help analyze sensitive data that it never receives? How does a scientist get an answer whose code, assumptions and sources are visible, so that it can be checked? And once an entire workflow has been handed off, how is the result tested for trustworthiness? These three skills are the learning outcomes of Claude Academy's beta course AI Fluency for Scientists.